`thinking: {type: "between_tools"}` is the Claude API setting that turns thinking off on Claude Sonnet 5.5. With it, the model does not think before responding, and the short updates that it writes between tool calls come back as thinking blocks. It stands in for `thinking: {type: "disabled"}`, which returns HTTP 400 on Claude Sonnet 5.5. The other option is to leave thinking on at a lower effort.

```json
{
  "model": "claude-sonnet-5-5",
  "thinking": {"type": "between_tools"}
}
```